A summer-camp registration service wants to cap the cost of its parent Q&A assistant by paying in advance and letting the balance run down. The developer looks for a top-up button for Claude in Microsoft Foundry and finds none.

Prepaid credits aren't offered on Claude in Microsoft Foundry or on Claude Platform on AWS. Both are postpaid only: you pay in arrears for usage that has already happened.

The timing has two parts. Every hour, Anthropic reports the quantity of Claude Consumption Units (CCUs, the $0.01 USD billing unit) to the marketplace, which is the Azure Marketplace for Foundry and AWS Marketplace for Claude Platform on AWS. Invoices are then issued monthly. The camp should set money aside for a monthly invoice, and the developer can follow aggregated CCUs in Azure Cost Management.